A gateway between the Claude add-ins for Microsoft Office and Google Cloud Vertex AI should forward the bearer token that it receives and keep no copy, because the token is the signed-in user's Google OAuth token with the `cloud-platform` scope. It arrives as `Authorization: Bearer`, one of four headers (`authorization`, `content-type`, `accept`, `user-agent`) that are identical to those of a direct call to Vertex AI. This handling applies whenever an admin has routed the Vertex AI direct connection through a gateway with the manifest parameter `gcp_base_url`.